**How Linked billing decides who pays for a Claude API request**

Linked billing is a Claude Platform feature that lets a product charge its Claude API requests to a customer's own Claude organization. It involves two organizations, the developer's and the customer's, and three objects that tie them together.

The first object is the user profile, a record kept in the developer's organization that stands for one customer. A developer who already has a profile for the customer can link it, provided that the profile isn't archived. The profile keeps its ID and its usage history after linking.

The second object is the connection. The customer approves the developer's OAuth app a single time, and that approval creates a connection between the customer's Claude organization and one of the developer's user profiles.

The third object is the operator service account, which belongs to the developer. Once the connection exists, the developer's back end sends Claude API requests as this account and names the customer's user profile. The caller is therefore the developer, while the profile ID carried on the request tells Anthropic whom to bill.

Connections are one-to-one inside a single app. A customer's Claude organization can be linked to only one of the developer's profiles, and a profile can be linked to only one organization. For that reason, the developer should settle which profile stands for which organization before the first customer links.

Linked billing is in beta on the Claude API. Its beta header is `user-profiles-billing-2026-10-01`, and only requests that send `billing_policy` have to include it.